**I look after Claude Code for our whole company. Half the developers are on latest and half on stable. Can I make everyone use the same one?**

You can, with managed settings. For enterprise deployments, Claude Code lets you enforce one release channel across the organization that way, instead of relying on each developer to choose. The channel is controlled by the `autoUpdatesChannel` setting, whose values are `"latest"` (the default) and `"stable"`.

Check how people installed Claude Code, too. Homebrew installations take their channel from the cask name, and apt, dnf and apk installations take it from the repository, rather than from `autoUpdatesChannel`.